**Are Claude Fable 5.2 refusals free if nothing was generated?**

*My thinking: no output, so no charge and no hit to my limits. And if I then retry on another model, am I stuck with the cache cost?*

The first half is mistaken. For a Claude Fable 5.2 refusal that comes before any output, billing is decided by the refusal category, so you can't assume it's free. Rate limits have no such distinction: the refused request is counted against them whether or not you were charged.

On the retry, there's a mechanism called fallback credit. It gives back the prompt-cache cost that comes from switching models.